**Q: Computer use on my Mac refuses things it used to do, and some apps seem more locked down. Did I break something? My coworker also got a warning dialog that I never saw.**

Both differences match Claude Code 2.1.335, released on December 3, 2026. That version updated computer use on macOS to newer safety rules, so more actions are refused and more apps have less access.

The dialog was a second change in the release. Turning on computer use in `/mcp` on macOS began asking first, in a dialog that shows its warnings. People who already had computer use on aren't asked. If you enabled it before updating and your coworker enabled it afterward, only your coworker would see the dialog.